**Turning async calls into ordinary calls: the first two steps**

Turning async calls into ordinary calls is a fix for several async tool errors in the Claude Messages API. It leaves each tool call with one final result. Step one ends every running call, either by waiting for its final result or by ending the call yourself. Step two edits `messages`: each async call's first result is replaced with one final result that contains the output Claude should keep, without text that says the call is running.